`safeguards-data/slab/` and `slab/` are where new objects should appear while you send requests from a workspace with customer-owned Amazon S3 storage in Enterprise Frontier Safeguards (EFS, in beta). Watch them to notice a failure. Don't wait for an email about it, and don't rely on the bucket's status alone. One exception matters for new setups: if you selected the storage destination in the last few hours and nothing has arrived, the change might not have taken effect.